Halfway through creating an app in the Claude Console, the developer of a sermon-outline tool hits a dialog asking how the back end will authenticate. The back end isn't built yet, and he is about to cancel.

Canceling isn't necessary. An OAuth app for Linked billing, the beta feature that lets congregations pay for Claude usage through their own Claude organization, can be created before authentication is configured. He clicks **Skip for now** when the dialog box asks for client authentication, then clicks **Skip for now** a second time on the **API authentication** screen. The Console creates the app.

Skipping only postpones the work: the settings from both screens are filled in later. Until they are, the app's page shows a warning about what to set up next.